**Q: What changes in how you delegate once an agent can keep working for hours? Has any company described this?**

Rakuten has. Yusuke Kaji, its General Manager of AI for Business, told Anthropic in a Q&A on Claude Managed Agents that the biggest change was this: "we delegate goals, not tasks." Earlier, Rakuten had to break work into well-defined chunks for an agent to execute. Once agents could work for hours, the company shared the objective or end state it wanted, and the agent decided which tasks should be done. Kaji said the result was that Rakuten could validate more hypotheses without investing as much cost and time.